**Q: I've got my `IZoomVideoSDK` pointer in a Windows app, but I don't see methods on it for muting, camera control or chat. Where do those everyday features live?**

They live on helper objects, and `IZoomVideoSDK`, the main interface of the Zoom Video SDK, has a getter for each one. The Zoom plugin's Windows API reference in anthropics/knowledge-work-plugins lists these core accessors:

- `getAudioHelper()` covers microphone and speaker control.
- `getVideoHelper()` covers camera and video control.
- `getUserHelper()` covers user management.
- `getShareHelper()` covers screen sharing.
- `getRecordingHelper()` covers cloud recording.
- `getChatHelper()` covers chat messaging.
- `getCmdChannel()` covers custom signaling.

The last getter does not follow the "Helper" naming pattern, and it returns `IZoomVideoSDKCmdChannel*`.

```cpp
virtual IZoomVideoSDKChatHelper* getChatHelper() = 0;
virtual IZoomVideoSDKCmdChannel* getCmdChannel() = 0;
```